Look at the feature that generated a span to learn how that span is classified for retention, since Claude API OpenTelemetry spans match their originating feature on this point. After a span arrives, the retention and access controls of the receiving service govern it, and it is no longer with Anthropic but with that service. For HIPAA organizations, exporting metadata is available. The classification in question is zero data retention (ZDR) eligibility, which OpenTelemetry export has, subject to restrictions for Covered Models.